**Setting an existing session's cap to $5 in Python**

To move the spend ceiling of an already budgeted Claude Managed Agents session to five dollars, express the figure in cents and as a string: `"500"`. Writing `"5"` would mean five cents, and decimal forms such as `"25.00"` are rejected. The value goes in `max_list_cost.amount`, next to the currency `"USD"`. In the Python SDK, the beta method that applies it is `client.beta.sessions.update`:

```python
updated_session = client.beta.sessions.update(
    session.id,
    budget={"type": "limit", "max_list_cost": {"amount": "500", "currency": "USD"}},
)
```

Afterward, `updated_session.budget.max_list_cost.amount` reads `500`.